Season planning at a regional theater involves two agents, one that drafts rehearsal schedules and one that tallies ticket sales. Each will run dozens of times, and both need the same kind of sandbox. The developer expects to rebuild every definition for every run and to duplicate the sandbox setup for each agent.

Neither is necessary on Claude Managed Agents, Anthropic's hosted agent product, because both configurations that a developer supplies can be reused. The agent config, which holds tools, skills, model and system prompt, is reusable and versioned, so the scheduling agent is defined once and serves run after run. The environment config, which describes the sandbox, is reusable across agents, so a single one can serve both the scheduler and the sales tally.

The theater ends up with two agent configs and one environment config. Every run is a session, started with `sessions.create()`.